**The DCF test prompt for the Financial Modeling Suite**

The DCF (discounted cash flow) test prompt in the Claude Cookbook notebook "Building custom Skills for Claude" (October 15, 2025) exercises the Financial Modeling Suite custom skill on a company called TechCorp. It supplies three years of historical financials, projections for growth and margin, and market assumptions: WACC of 10%, a 25% tax rate, $200M net debt and 100M shares outstanding. It then asks Claude for an Excel file containing revenue projections, free cash flow calculations, terminal value, a bridge from enterprise value to equity value, and a sensitivity table on WACC and terminal growth.